**Same output, less waiting: which Claude Platform feature is that?**

Fast mode. It's the feature meant for getting the same Claude response written sooner, so use it when speed is your only complaint.

Thinking settings address a different set of problems. Thinking is the reasoning Claude does before it answers, and you adjust it when you want to see how an answer was reached, when hard questions get shallow replies, when routine requests carry more paid reasoning than they need, or when users can't follow a long agent task. If the response is already what you want and you only need it delivered earlier, keep thinking as it is and use fast mode.